**When a leftover space breaks a request to Claude Opus 4.5**

Picture code that builds the start of Claude's reply by joining strings and leaves a space at the end:

```python
{"role": "assistant", "content": "Summary: "}
```

Sent as the last item in `messages` to `claude-opus-4-5-20251101`, this message gets a 400 error from the Claude API. Reading `message` in the error shows the reason. A final `assistant` message is called a prefill, and the Claude 4.5 and earlier models that accept prefills reject any that end with whitespace. Dropping the space, as in `"Summary:"`, removes that cause of failure.